Your executor clicks `ref_5` on a documentation page and notices that the browser now has a second tab, which Claude never asked for. Under the Claude API's browser use tool (`browser_toolset_20260801`), answer with a `tool_result` that sets `"toolset_name": "browser"` and holds two content blocks. One is text like `Clicked element ref_5.` The other is a `browser_state` block listing `tab-1` and `tab-2`, with `"active": true` on whichever one you left active, possibly still `tab-1`. The new tab is named by a `tab_opened` state change:

```json
"state_changes": [{ "type": "tab_opened", "tab_id": "tab-2" }]
```